**Test plan: a gateway that forwards Claude beta names to several platforms**

*Component under test.* A gateway receives a list of beta names (identifiers for experimental Claude API features) and builds the outgoing request for a chosen platform. The cases below use the placeholders `feature1` and `feature2`.

**Case 1: header platforms.** For the Claude API, Claude in Microsoft Foundry, Claude Platform on AWS, Claude Models on Google Cloud (Anthropic managed and Google managed), and Claude in Amazon Bedrock through `bedrock-mantle` endpoints, assert that the names appear in `anthropic-beta`.

**Case 2: no renaming.** Assert that names pass through unchanged. A beta has one name wherever it is accepted. Acceptance itself differs by platform, so do not expect every beta to work on every target.

**Case 3: Claude API equivalence.** Send `anthropic-beta: feature1,feature2`, then send two separate `anthropic-beta` headers. The Claude API reads every such header, so both forms should enable the same betas. The CLI is similarly flexible: `--beta feature1,feature2` and `--beta feature1 --beta feature2` are both valid.

**Case 4: Google managed.** For Claude Models on Google Cloud (Google managed), assert that exactly one `anthropic-beta` header leaves the gateway, with commas between names. Additional headers are ignored there, and the betas inside them have no effect.

**Case 5: InvokeModel.** For Amazon Bedrock's InvokeModel API, inspect the body instead of the headers. It must contain one array element per name:

```json
"anthropic_beta": ["feature1", "feature2"]
```

**Case 6: memory stores.** Memory store endpoints need a beta header that varies with the target. Expect `agent-memory-2026-07-22` on the Claude API and `managed-agents-2026-04-01` on Claude Managed Agents for Amazon Bedrock.